**Delegated tasks that both explore and modify code in Claude Code**

Some tasks in Claude Code cannot be finished by searching alone. They may mix exploration with modification, need complex reasoning to interpret the results, or involve several steps that depend on one another. For these, Claude delegates to a built-in agent that holds every tool available to subagents and uses the parent conversation's model by default. It is the general-purpose subagent, built for complex research, multi-step operations, and code modifications.